Key set replacement is a Keycloak maintenance task for a realm that accepts the workload authorization grants signed by a self-hosted Claude Managed Agents deployment. It has three parts, and it should happen at once when a new set arrives:

1. Replace the set in the **JWT Authorization Grant** identity provider.
2. Replace the set in the deployment's client.
3. Open that client's **Settings** tab and click **Save**.

Skipping the third part carries a risk, since a key that is no longer in the set can keep working.